`SENTRY_PROJECT` and `SENTRY_DSN` are the two project settings on the Sentry side of the Sentry autofix quickstart in anthropics/claude-quickstarts, and they live in different places. The slug of the Sentry project, either a new Node project or an existing one, goes in `.env` as `SENTRY_PROJECT`. That project's DSN goes in the demo app's environment as `SENTRY_DSN`. The Sentry organization also needs the GitHub integration, with the repository added to it, because that is what makes a "Fixes <short-id>" line link a pull request to its issue.